Vapi, the enterprise voice agent platform, had strong signups but soft activation before it built Composer, its Claude-powered setup agent. CEO and co-founder Jordan Dearsley said technical users could reach a prototype in a day or two, and described the rest this way: "If you were not, you were either in a support channel, a sales conversation, or you logged out." New customer activation depended on documentation, example code and Vapi's field engineering team. The company set a goal of getting a non-technical user from signup to a working voice agent in under 30 minutes through natural language alone.